**The adaptive version of our Claude Sonnet 4.6 call returned a good answer on my first try. Ship it?**

One success isn't a comparison. Before shifting traffic from extended thinking to adaptive thinking on the Claude API, replay a sample of real requests with the new settings and set the results beside those from the `budget_tokens` version. Three things are worth comparing:

- Answer quality.
- Latency.
- Thinking token counts, reported in `usage.output_tokens_details.thinking_tokens`.

Watch `stop_reason` during the run as well. A value of `max_tokens` tells you to raise `max_tokens` or reduce the effort level in `output_config.effort`. The very first request after the switch misses the prompt cache, since thinking settings belong to the cached prompt.